**Q: Ample Computer databases: Postgres only?**

No, there are four options. Through Ample Computer, the website and app hosting plugin in the Claude marketplace, Claude can create Postgres, MySQL, Redis or MongoDB databases. The plugin's listing adds that Claude connects the database to your app for you, so that step is handled along with the creation.

Four of the plugin's listed tools deal with databases:

- `ample_database_create`
- `ample_database_delete`
- `ample_database_get`
- `ample_database_list`

As the names indicate, they cover creating a database, deleting one, getting a single one and listing the databases you have.